`process_tool_call(tool_name, tool_input)` is the Python function in the Claude Cookbook's Pydantic tool use recipe (April 12, 2024) that validates Claude's tool input and then runs the tool. It builds the Pydantic models `Note` and `Author` from the input, passes the checked values to the developer's `save_note` function, and returns a `SaveNoteResponse`.

```python
from pydantic import BaseModel, EmailStr, Field

class Author(BaseModel):
    name: str
    email: EmailStr

class Note(BaseModel):
    note: str
    author: Author
    tags: list[str] | None = None
    priority: int = Field(ge=1, le=5, default=3)
    is_public: bool = False

class SaveNoteResponse(BaseModel):
    success: bool
    message: str

def save_note(note: str, author: dict, priority: int = 3, is_public: bool = False) -> None:
    print("Note saved successfully!")

def process_tool_call(tool_name, tool_input):
    if tool_name == "save_note":
        note = Note(
            note=tool_input["note"],
            author=Author(name=tool_input["author"]["name"], email=tool_input["author"]["email"]),
            priority=tool_input.get("priority", 3),
            is_public=tool_input.get("is_public", False),
        )
        save_note(note.note, note.author.model_dump(), note.priority, note.is_public)
        return SaveNoteResponse(success=True, message="Note saved successfully!")
```